A woman who runs a small bed-and-breakfast keeps hearing from guests that they asked a chatbot where to stay. She wonders whether any of those assistants ever point people to her own site, and whether the site has faults she can't see.

Website Auditor, a plugin listed on the Claude marketplace, covers both halves of her question. It pairs AI visibility checks, meaning checks on how a website appears in AI assistants, with site audits. According to its listing, it lets a user see whether ChatGPT, Perplexity, Claude and Gemini recommend a website.

She can find it at `claude.com/marketplace/plugins/website-auditor` and use the "Add to Claude" link there. Auditing her own site requires a Website Auditor subscription, while a sample report is available without an API key.